A recruiting startup on Claude Platform set up a service account to fetch flagged candidate-screening chats, and the request for a message's text returns 403.

This request is a Safety Cases API message read, and on Claude Platform a 403 calls for these checks:

1. Send an access token for flagged messages.
2. Make sure the token has the `flagged_messages:read` scope.
3. Make sure the token's user or service account has the admin role.
4. Unset `ANTHROPIC_API_KEY` and `ANTHROPIC_AUTH_TOKEN` if they hold other credentials.
5. If the organization has an IP allowlist, send the request from an address on it.

```bash
unset ANTHROPIC_API_KEY ANTHROPIC_AUTH_TOKEN
```

For the startup, the scope alone is not enough: its service account needs the admin role too, and under an allowlist the machine making the call needs a listed address.